**Managing Backlog projects and issues from a Claude conversation**

Someone who keeps projects, issues, comments and wikis in Nulab's Backlog can handle them directly while talking with Claude, and the same goes for version-control activity. This requires a connection between Claude and Backlog. The Claude marketplace lists a plugin that supplies that connection, and its name is Backlog MCP Server.